A podcast app summarizes episode transcripts with Claude. To guess how large each request will be, its developer divides the character count by a rough constant, and the estimate is often off for episodes full of names and jargon.

The Claude Token counting API replaces the guess. Tokens are the units in which a message's size is counted, and this API calculates the total number of tokens in a message before that message is sent to Claude. The app can count each transcript message first, then decide whether to send it whole or split it into parts. Token counting was added on November 1, 2024, and has been available without a beta header since December 17, 2024.